**Q: I use Claude Code in the terminal, but my teammate uses the desktop app. Is that a different product? Would I have to redo my project config if I switched?**

It's one product. Claude Code has a single underlying engine behind all of its surfaces: the CLI, Desktop, VS Code, JetBrains, the web, and mobile. What changes is the way of working that each surface is tuned for, and nothing stops you from using several of them on one project.

Your config carries over for local sessions. Whether a local session starts in the CLI, in Desktop, or in one of the IDE extensions, it reads the same settings, the same `CLAUDE.md`, and the same `.mcp.json`. That shared reading applies to local sessions on those surfaces.